Imagine a streamed Claude API request with two user-defined tools, `write_file` and `send_email`, where only `write_file` has unbuffered input switched on. Input for `send_email` still follows the default, with each parameter buffered and validated before its fragments are sent. The switch does not carry over from one tool to another. To cover both, each definition needs its own `"eager_input_streaming": true`. That advice holds only when the client is able to deal with invalid JSON in tool input.